**What `server/discover` returns on a modern MCP connection**

`server/discover` describes the server on a modern connection, meaning one that uses the 2026-07-28 revision of the Model Context Protocol. When the MCP Inspector connects this way, the call supplies `capabilities` (which include `extensions`), `instructions`, and the list of `supportedVersions`. The server's name and version come by a separate route: they arrive in the result's `_meta`, under the key `io.modelcontextprotocol/serverInfo`.